An organization that routes Claude for M365 through an LLM gateway, Microsoft Foundry, Google Cloud Vertex AI, or Amazon Bedrock finds its usage and cost data in the gateway's logging and the cloud provider's billing console. Where people instead sign in to the Excel, PowerPoint, Word, and Outlook add-ins with Claude accounts directly, administrators use Claude's own usage analytics and spend tracking features.